**Q: I've built multi-agent systems before, and my read is that Renewal Watcher can trigger other legal agents but only through the orchestrator. Do I have that right, and which agents?**

You have it right. In the design of the Renewal Watcher template in anthropics/claude-for-legal, named agents never call each other directly, and routing is the orchestrator's job. The mechanism is a `handoff_request`, the same kind of output that the `alert-writer` worker emits for Slack delivery. Besides Slack, a `handoff_request` can route into two related agents. It can go to `deal-debrief` when a post-signature deviation check is needed, or to `playbook-monitor` when renewal-time deviations accumulate into a pattern.